The settings screen of a greenhouse-monitoring app lets growers pick a Claude model, and every option must work with sensor tools on the private network. The developer fills the dropdown from the models supported by MCP tunnels on Claude Platform, a research preview on the Claude API for calling private Model Context Protocol (MCP) servers.

| Family | Model IDs |
| --- | --- |
| Haiku | `claude-haiku-5-5`, `claude-haiku-4-5-20251001` |
| Sonnet | `claude-sonnet-5-6`, `claude-sonnet-5-5`, `claude-sonnet-5`, `claude-sonnet-4-6` |
| Opus | `claude-opus-5-6`, `claude-opus-5-5`, `claude-opus-5`, `claude-opus-4-8`, `claude-opus-4-7`, `claude-opus-4-6`, `claude-opus-4-5-20251101` |
| Mythos | `claude-mythos-5-2`, `claude-mythos-5-1`, `claude-mythos-5`, `claude-mythos-preview` |
| Fable | `claude-fable-5-2`, `claude-fable-5-1`, `claude-fable-5` |

All five families appear, twenty IDs in total. Two carry date suffixes, `claude-haiku-4-5-20251001` and `claude-opus-4-5-20251101`, and the developer copies those in full. The feature's beta header is `mcp-client-2026-11-21`.